"Organizations with restricted changes" names the organizations that are unable to add GitHub repositories to a Claude Tag Bundle, the object that can give Claude repository access wherever it is attached in Slack. Those that store data outside the US are among them. The restriction also blocks one less obvious edit: replacing an `owner/*` entry such as `acme-labs/*` with individual repositories to keep counts as adding them. This matters to anyone planning automation on the Claude Tag API, which is in beta and offered only to Claude Enterprise organizations.